An independent developer is planning travel to Tokyo and hopes to be at both of Anthropic's developer events there. Before booking a hotel, she needs to know whether they fall close together or would mean two separate trips.

Anthropic scheduled each Extended event for the day after the Code with Claude event in the same city. Code with Claude is Anthropic's developer event series, and Extended is the second event, just for independent developers and early-stage founders. In Tokyo, Code with Claude was set for June 10 and Extended for June 11, so one trip would span both. The pattern held elsewhere: Extended in San Francisco was scheduled for May 7, following May 6, and Extended in London for May 20, following May 19.